A Linux administrator speaks his prompts to Claude Code on a laptop, and recording sometimes dies mid-thought. He can't tell whether to look at the network or at the audio setup.

In tap mode of Claude Code CLI voice dictation, where a tap of `Space` starts recording, the footer names the cause. Audio streams to Anthropic's servers for transcription, and `dictation stopped: lost the connection` means that the connection to the transcription service closed, or couldn't be opened again after it failed. The other message, `dictation stopped: lost the microphone`, means that the program recording the microphone, such as SoX or `arecord`, exited or couldn't start. On Linux, Claude Code falls back to those tools when its built-in native audio module cannot load.

Either way, his dictated words stay in the prompt unsent, and pressing `Enter` sends them.